At a corporate development review, a board member hears that the target grew quickly and asks whether the whole industry grew just as fast. She also wants to know where the industry figures came from.

Tab 7, Market Analysis, handles these questions in Excel workbooks built with the datapack-builder skill, which belongs to the Investment Banking plugin in Anthropic's financial-services GitHub repository. Its purpose is industry context and competitive positioning. The skill tells Claude to cover market size and growth trends, an overview of the competitive landscape, market share analysis, and industry benchmarks and peer comparisons. The regulatory environment is covered if relevant. The format mixes narrative text and tables, and sources for market data are cited. The board member can set the target's growth against market growth and peers, then follow the citation to see the origin of each market figure.